A tutoring platform's lead agent delegates to two listed helpers, one for math and one for writing. The developer sends an update naming only a new chemistry helper, then finds the first two gone from the list.

In Claude Managed Agents (beta), a `predefined_agents` list sent in an update replaces the stored list, so adding a helper means sending all three entries. This is one of the rules for an agent update that keeps the `multiagent_20261001` type in the `multiagent` block, the block that configures work with other agents. Such an update changes only what it sends. A setting or field left out keeps its stored value, so the developer need not resend `workflows` or `advisor`. One sent as `null` takes its default, as does everything inside it, whatever was stored. The type isn't offered on Amazon Bedrock.